**Q: What does a run of the QA-check skill from Anthropic's sample prompt look like? A long written report?**

The sample prompt in Anthropic's Education Report "How people check Claude's work" asks Claude for a visual scorecard published as an artifact, not a text report. The scorecard has three parts:

- A verdict at the top naming the single most important fix.
- A one-row strip showing every question's status at a glance: pass, fail, or flagged.
- One row per question with the status, the quoted line from the draft, and one concrete fix.

The chat reply after a run is two lines, the verdict and the counts. When building the skill, the prompt has Claude show it to you for review first and then run it once on your example so you can see the scorecard.